**I built something with Claude and thought about opening an issue on anthropics/claude-cookbooks to show it off. I suspect the repo's review-issue command would redirect and close it. Right?**

Yes, that is what its guidelines call for. `.claude/commands/review-issue.md` says the repo is for cookbook issues, not community showcases. An issue sharing an external project counts as a Community Resource: Claude thanks the author, redirects to better venues and closes the issue after redirecting, subject to the user's approval. The example reply is: "Thanks for sharing your project! We don't track community resources as GitHub issues, but there are great places to share your work: the **#share-your-project** channel on our [Discord](https://anthropic.com/discord) or the [r/ClaudeAI](https://reddit.com/r/ClaudeAI) community on Reddit."